Attaching a user profile to a Claude API message request in TypeScript takes the profile's id, supplied as `user_profile_id` in the `client.messages.create` call. That id is returned by the SDK's profile calls, which create a profile, retrieve one by id, or list them. The feature is non-beta, and its three methods (`create`, `retrieve` and `list`) sit under `client.userProfiles`.

```typescript
// id is the id of a profile made with client.userProfiles.create(...)
const profile = await client.userProfiles.retrieve(id);
const profiles = await client.userProfiles.list();
```